A legal engineer reading through the regulatory-legal plugin in Anthropic's claude-for-legal repository wants to know the exact layout of the tracker file and the rule for sending Slack messages, but the `comments` skill file does not spell them out. They are kept in another place, the gap-surfacer reference skill. Three things live there: the semantics of the `comment-decision` `gap_type`, the per-send Slack confirmation rule, and the schema of `comment-tracker.yaml`, the file that holds all tracked NPRMs (notices of proposed rulemaking) and their status. The `comments` skill tells Claude to load gap-surfacer before doing substantive work. The engineer should open that skill for the schema and the confirmation rule.